A site reliability engineer joins late and wants the complete findings of @Claude's investigation, but he is unsure where in Slack to look. The `incident-investigate` skill of the claude-tag-oncall plugin keeps its full ranked report, with the tables, for one final post marked `🏁 [Investigation complete]`. By default that post includes a chart of the key signal, a mechanism diagram, or both. Its location depends on the kind of channel. In a dedicated incident channel, the short-lived kind opened per incident, the post is also sent to the channel's top level. In a monitoring channel, the team's standing channel where its alerts land, the post stays in the alert's thread. If the problem was handled in the monitoring channel, he should open the thread under the alert.